**Q: When Claude tells me I've hit my limit, do I have to dig through settings to use my free reset?**

You don't. If you have a Claude limit reset, the offer that eligible plans occasionally get to restore usage, the message shown when you reach a limit carries the same "Reset for free" button. The other place to find it is the **Limit resets** section of Settings > Usage in Claude on the web, Claude Desktop, or Claude Mobile. One exception applies: Claude Code in the terminal or IDE doesn't currently have the button, so use the browser, desktop, or mobile app. A used reset can't be undone.